Reading other people's finished code has not worked well for a backend developer at a dental-appointment reminder service. She can run the examples, but she can't say why they are written the way they are, and she would prefer to be taught in order, one idea after another.

Anthropic offers that kind of material alongside its code samples and guides. The Courses resource consists of lessons on building with Claude that proceed step by step, and it is found at:

```
https://academy.claude.com/courses
```

She can open that address and work through the lessons there. The other Claude learning resources stay useful for different purposes. The Claude Cookbook supplies replicable code samples and implementations, and the use case guides are in-depth production guides. For teaching in lesson form, the Courses at academy.claude.com are the fit.